**Q: I only tweak the system prompt between turns and never touch the messages. That can't upset Claude Sonnet 5.6, can it?**

It can, once the request sends a thinking block back. The API then runs a prefix check, which verifies that nothing before that block has changed. The check covers three things: the system prompt, the tools, and every earlier message. A system prompt tweak is therefore an edit, just like rewriting an old message or altering a tool definition.

By default, a Claude Sonnet 5.6 request that fails the prefix check returns a 400 error saying that the block is "bound to a different conversation". Keep conversations append-only, and replace the tweak with a way of changing instructions that leaves everything earlier in the request intact.